**Q: Our logs show token requests from Claude Managed Agents failing for missing client credentials. Did the customer forget to configure a secret?**

Nothing was forgotten. A request carrying a workload authorization grant (beta, by request) has no client ID or secret. The grant, a JWT identifying the agent, arrives in `assertion` on a form-encoded POST (line breaks added for readability):

```http
POST /token HTTP/1.1
Host: auth.example.com
Content-Type: application/x-www-form-urlencoded

grant_type=urn%3Aietf%3Aparams%3Aoauth%3Agrant-type%3Ajwt-bearer
&assertion=eyJhbGciOiJFUzI1NiIs...
&resource=https%3A%2F%2Fmcp.example.com%2Fmcp
&scope=tickets%3Aread
```

Decoded, `grant_type` is `urn:ietf:params:oauth:grant-type:jwt-bearer`. The fix is on your side: the authorization server has to accept RFC 7523 JWT bearer token requests without client authentication, and it has to let you inspect the JWT's header and claims so you can verify the grant.